**Will I be able to log what Claude Opus 5.6 says when it advises my agent? I went with it because it's the default.**

You can log that a consultation happened, but not its text. Claude Opus 5.6 (`claude-opus-5-6`) is the default advisor choice in Claude Managed Agents (beta), where an advisor is a model that the primary thread consults mid-turn. It is a redacted advisor. When the advice is delivered as an `agent.thread_message_received` event, the content that your client sees is:

```json
[{"type": "redacted"}]
```

Your agent is not affected by this, since it reads the full advice server-side. The redaction applies on every client surface, so looking at the thread some other way won't reveal the text.